An application can have caching and streaming in place on the Claude API without anyone having confirmed that they function. A count of cache reads above zero is one piece of evidence that caching is working, and the code or logs are where such evidence is found. Confirming this comes before the search for further ways to cut the wait. That order is the one `/claude-api latency-optimize` follows when a team asks what remains after streaming and caching.